**Allowing fetches to a site and all its subdomains in Claude Code**

To let Claude fetch from `example.com` and also from hosts like `api.example.com` and `a.b.example.com`, write two permission rules, because neither of them covers the other's hosts. The exact-name rule handles the main domain and nothing under it. The rule with a leading `*.` handles subdomains however deeply nested, and leaves out the main domain; as a wildcard rule it requires Claude Code v2.1.172 or later. The pair of WebFetch `domain:` rules looks like this in `settings.json`:

```json
{
  "permissions": {
    "allow": [
      "WebFetch(domain:example.com)",
      "WebFetch(domain:*.example.com)"
    ]
  }
}
```